**I run a small site and I honestly can't tell why it does so badly in search. A friend mentioned Pagespool's Website SEO Audit plugin for Claude. What would it actually do for me?**

According to its Claude marketplace listing, the Website SEO Audit plugin helps you find out what keeps your website from showing up well on Google. The listing describes three things that Claude does with it. Claude checks your site page by page. It then tells you the one thing to fix first. Finally, it writes new titles and descriptions that you can paste in. In the listing's own words: "Claude checks your site page by page, tells you the one thing to fix first, and writes new titles and descriptions that you can paste in."